Tomás, a mobile developer on the Pro plan, pasted a long list of saved preferences from his previous assistant into Claude and clicked "Add to memory." More than a day later, his preference for a particular testing framework still isn't reflected, even though it is clearly about work.

He has the legacy memory experience, identified by Memory appearing in Settings > Capabilities. Memory import, the flow that brings memories from other AI providers into Claude, is experimental and still in active development, so Claude may not always successfully incorporate what was imported. Updated memory normally shows within 24 hours on the legacy experience, and that window has passed. Tomás can review what Claude extracted by clicking "Manage edits," and he can add the missing preference as an edit through Settings > Capabilities and "View and manage memory."